**More and more of our API traffic is going to come from AI agents instead of people. Is there anything in the Postman plugin for Claude that tells me whether my API works well for them?**

Yes, that is the job of `ai-readiness`, one of the components included in the Postman plugin. It is meant for assessing or improving three things: how well AI agents can discover an API, how well they can call it, and how well they can recover when they hit errors. It scores something you already have, either an existing Postman collection or an OpenAPI spec, so either description of your API can be the input to the assessment.